`merchant-agent/agent.yaml`, inside the `merchant-agent/managed-agents` directory of anthropics/commerce-agents, is the manifest of the merchant agent on Managed Agents. It sets the model and effort and declares 5 skills, 18 merchant tools and 4 presentation tools. Next to it is `merchant-agent/system.md`, the system prompt. That file is derived from `merchant_agent.prompt.build_static_system`, and its header lists how it differs.